A small infrastructure team at an architecture firm is listing the cloud resources to request for an internal drawing-notes assistant. They want to file only the tickets that are strictly needed, and they aren't sure whether both storage and an encryption key belong on the list.

For Enterprise Frontier Safeguards (EFS, in beta) on Claude Models on Google Cloud (Anthropic managed), only the storage is mandatory: you need your own bucket. Bringing your own encryption key for the workspace is optional, and a workspace without one uses an Anthropic-managed key. The team can therefore skip a customer-managed key and still turn on EFS.

Both resources are added in one place. In the Claude Console, go to the Data retention page at `https://platform.claude.com/data-controls/retention` and select **Organization** at the top of the page before adding the bucket and any key.